Claude for Outlook sends conversations to Anthropic when the user signs in with a Claude account and connects directly to Anthropic. What is sent includes the content that Claude reads from the mailbox and calendar, plus any files the user attaches. The add-in's option to clear chat history removes only the copy in the browser. Messages and attached files that Anthropic keeps are not deleted by it.